`modelPricing`, when it comes from Claude Code's cache of server-managed settings, doesn't apply at startup the way most cached keys do. It takes effect only after the session's own fetch from Anthropic confirms the settings payload. Until that confirmation, the cost figures that developers see in `/usage` and in the status line are shown at list price.